If Claude Code opens with the notice `Per your organization's policy, some features are limited · /status for details`, entering `/status` helps explain it. `HIPAA` on the `Organization configuration` line of the **Status** tab, along with a footer tag at the right beneath the prompt, means the local session runs under the Claude Enterprise HIPAA configuration. That tag says `HIPAA configured` from v2.1.286 and said `HIPAA` in earlier versions. These signs cover local sessions only. They also can't distinguish the unified HIPAA configuration from the earlier (local mode) one, since both look identical here.